**Worked example: saving a conversation after an async tool loop fails**

A Python application uses async tools on the Claude Messages API, following Anthropic's tutorial loop. Claude has called the slow `run_tests` tool for the `api` and `web` packages, and both calls were answered with running results while the tests run in the background. The `web` run finishes, but an error ends the loop before its result is sent.

```python
try:
    run_loop()
finally:
    end_running_calls()
    save_conversation(messages)  # the application's own storage function
```

Because of `finally`, the program's cleanup function runs despite the error, as it would after a failed request. It first collects the unsent `web` result through the program's helper call `take_finished(0)`. For `api`, which is still running, it builds a result that ends the call:

```python
{
    "type": "tool_result",
    "tool_use_id": tool_use_id,
    "content": "api: This tool call was stopped before it finished. Its outcome is unknown.",
    "status": "failed",
}
```

The remaining lines empty the bookkeeping, stop the work, and record both results:

```python
running.clear()
packages.clear()
stop.set()
executor.shutdown(wait=False, cancel_futures=True)
if unsent:
    add_results(unsent)
```

No API request goes out during cleanup. The two results exist only in `messages` and take effect when the conversation is sent again, which is why the save comes directly after the cleanup and happens even on failure.

Suppose the user later writes a follow-up question. The tutorial's `add_results` helper expects the last message to hold nothing but results, and it rebuilds that message when newer results arrive before a response. An application that takes further user input should therefore keep the text separate from the results and let the helper assemble each `user` message, placing the text after the results.